**Review checklist: code and configuration of a Cloudflare Workers MCP server**

This checklist compares a project with the Workers scaffold in the `build-mcp-server` skill of Anthropic's mcp-server-dev plugin, which helps build MCP (Model Context Protocol) servers for Claude.

**In `src/index.ts`**

- `McpAgent`, Cloudflare's wrapper class, is imported from `agents/mcp`, and `McpServer` comes from `@modelcontextprotocol/sdk/server/mcp.js`.
- A class, named `MyMCP` in the scaffold, extends `McpAgent` and assigns a new `McpServer` to its `server` property.
- The constructor gets two arguments, as in the scaffold's example:

```typescript
server = new McpServer(
  { name: "my-service", version: "0.1.0" },
  { instructions: "Prefer search_items before get_item — IDs aren't guessable." },
);
```

- Tools are added through `this.server.registerTool()` within `async init()`.
- Every registration passes a name, then a config object, then an async handler. The example's config object has a `description`, a zod `inputSchema` and `annotations: { readOnlyHint: true }`.
- The example's handler returns an object whose `content` array holds an item with `type: "text"` and a `text` value.

**In `wrangler.jsonc`, the configuration file**

- `main` is `src/index.ts`.
- `compatibility_date` is `2025-03-10` in the version the skill shows, and `compatibility_flags` is `["nodejs_compat"]`.
- The migration and the Durable Object binding read as follows:

```jsonc
"migrations": [{ "new_sqlite_classes": ["MyMCP"], "tag": "v1" }],
"durable_objects": {
  "bindings": [{ "class_name": "MyMCP", "name": "MCP_OBJECT" }]
}
```

**Across both files**

- The class name agrees everywhere. After any rename of `MyMCP` in the TypeScript, two configuration values need the new name: the entry in `new_sqlite_classes` and the binding's `class_name`.